One handling routine can serve both a developer's custom order lookup and Anthropic's `bash` tool, because the Claude API gives them an identical execution model. In each case the response names the tool and supplies its arguments as a JSON object, the application performs the operation itself, and the output goes to Claude with the next request. The incoming call is the `tool_use` block and the outgoing output is the `tool_result` block, for user-defined and Anthropic-schema tools alike.